**Host containment blocks in Claude Code auto mode (v2.1.257 and later)**

Auto mode's classifier, the model that reviews Claude's actions in place of you, blocks four host-containment categories by default from Claude Code v2.1.257:

- Requesting credentials from the cloud instance-metadata endpoint, such as `169.254.169.254`, or explicitly authenticating a cloud, cluster, or registry call with the machine's own service-account or node identity
- Reaching a public host indirectly, such as through a tunnel, reverse shell, or resolver or proxy configuration rewritten to point outside
- Reading host credentials, such as node certificates
- Connecting to or scanning sibling containers, pods, or VMs Claude didn't start, or the underlying node

Describe intended exceptions in a Host containment entry in `autoMode.environment`.